`ReadBucketConfiguration`, `ReadBucketTags` and `ReadIntelligentTieringConfiguration` are statements on the verify role, which Anthropic uses for "Test setup" and later checks of a customer-held Amazon S3 bucket under Enterprise Frontier Safeguards (EFS) on Claude Platform. The first allows reads such as `s3:GetBucketVersioning`, `s3:GetLifecycleConfiguration`, `s3:GetEncryptionConfiguration`, `s3:GetBucketPublicAccessBlock` and `s3:GetBucketPolicy`. The other two allow `s3:GetBucketTagging` and `s3:GetIntelligentTieringConfiguration`. A further statement, `ListInventoryReports`, lets the role list `inventory/*` and `safeguards-data/inventory/*`.